Finding the largest movers, measured by biggest absolute change, is a check listed specifically for the TRES Finance Balance Trends report. That report, along with Asset Balances, Historical Balance Format, V2 and Archives, is also examined for missing prices, unverified tokens, entries with a zero or negative balance, top holdings ranked by fiat value, and total portfolio value. These balance-report checks come from tres-report-analyzer, a skill of the TRES Finance plugin for Claude Code.